**We relied on forcing one specific tool. What's the replacement now that we're moving to Claude Sonnet 5.6?**

Claude Sonnet 5.6 returns a 400 error for `tool_choice` types `any` and `tool`, so rebuild the Messages API request from these parts:

1. Send `tool_choice: {"type": "auto"}`.
2. State in the prompt when the tool should be used.
3. Enable strict tool use by marking the tool `strict: true`.
4. Put `additionalProperties: false` on every object in the tool's schema.

Strict tool use accepts only a subset of JSON Schema, so review your schema keywords and update your response handling as well. This setup doesn't guarantee a call. Under `auto`, Claude Sonnet 5.6 can reply without using the tool, and your code needs a path for that outcome.